**Code review: session creation for an async tools client (Python SDK)**

The change under review creates a Claude Managed Agents session (beta, header `managed-agents-2026-04-01`) with async tools, the feature that lets an agent keep working while its tool calls run.

```python
session = client.beta.sessions.create(
    agent=agent.id,
    environment_id=environment.id,
    async_tools={"type": "enabled"},
)
```

The author's plan reads: "Add a budget later if spend grows. Run tools when `session.status_idle` arrives, executing every ID in `event_ids`."

**Comment 1: the parameter is correct.** `async_tools={"type": "enabled"}` is the right shape for Python, and `session.async_tools.type` will come back as `enabled`. When the Go and Java services are ported, note that Go and C# use `AsyncTools`, while Java and PHP use `asyncTools`.

**Comment 2: the budget can't wait.** This request sets no session budget, and one can't be added once the session exists. Async tools can raise runtime and token costs, so decide on a limit now and include it in this same request.

**Comment 3: don't trigger on idle.** While other work is under way the session remains `running`, so an idle event for a given call may never be sent. A webhook for the call may never come either. Hold an event stream open and react to the event of each tool call.

**Comment 4: executing everything in `event_ids` will duplicate work.** A `session.status_idle` event with `requires_action` appears when nothing else is running while your tool works, and it can name a call that the client started earlier. Track the started calls, run each one once, and ignore idle events that list only calls already under way.